Who signed a Business Associate Agreement (BAA) with the company determines which limit comes into play on Google Cloud's Agent Platform. If the agreement is with the cloud provider, Claude traffic that includes protected health information (PHI) still has to stay out of the feature, exactly as it would with no agreement. If the agreement is with Anthropic, the organization cannot currently get the feature on this platform. The feature subject to both limits is Enterprise Frontier Safeguards (EFS), which is in beta.